Claude for PowerPoint is an add-in for Microsoft PowerPoint that brings Anthropic's Claude into the presentation workflow. Once it is installed and activated, you sign in with your Claude account and ask Claude to build or edit slides in your deck. The add-in is generally available, and the plans that include it are Pro, Max, Team, and Enterprise.